Following a tense voicemail from opposing counsel, Amara has an idea about how to time her client's next move. She is already recording the voicemail and wonders whether to add the idea in the entry's notes field so that she won't lose it.

That is the wrong place for it. The `/client-comms-log` skill in the legal-clinic plugin, from Anthropic's claude-for-legal GitHub repository, does not handle privileged or attorney-only notes. A student who needs to record strategic thinking puts it in the case's internal analysis file, not in the communications log. The log exists to record facts of contact, such as who communicated, when, and by what medium.

Amara logs the message with the medium `voicemail-received` and a short summary. The notes field is meant for things like language used, emotional tone or an observed family dynamic. Her timing idea goes into the internal analysis file.